A web developer at a recruiting agency has been asked to build a small helper that recruiters open right where they read and write email in the Zoom client. He needs to know which library to pull into his project and how.

What he is building is a Zoom Mail plugin, an app that runs inside the Zoom Mail tab. The Zoom Mail reference in the partner-built Zoom plugin for Claude (Anthropic's knowledge-work-plugins repository) says such plugins are built with the Zoom Apps SDK and gives two ways to get it. A project that uses npm installs the package:

```bash
npm install @zoom/appssdk
```

Alternatively, the page can load the SDK from Zoom's CDN with a script tag:

```html
<script src="https://appssdk.zoom.us/sdk.js"></script>
```

Either route gives his helper the Zoom Apps SDK for working in the Zoom Mail tab.